**`aiplatform.googleapis.com` and `region="global"`**

`aiplatform.googleapis.com` is the host of the global endpoint for Claude Models on Google Cloud (Google managed), and `"global"` is the region value that selects it in an SDK client. This endpoint type is the recommended one. It sends each request to any region that has available capacity, which fits workloads that want maximum availability and have flexible data residency. In Python:

```python
from anthropic import AnthropicVertex

client = AnthropicVertex(project_id="MY_PROJECT_ID", region="global")
```